A board-game rules helper resends the same long rulebook with each question. Its developer wants the repeated text reused between calls with a single setting for the whole request. The app runs Claude Fable 5.2 on Amazon Bedrock.

The single setting is automatic prompt caching, turned on by a top-level `cache_control` field. It won't work in this setup. On Bedrock's `bedrock-runtime` endpoint, a top-level `cache_control` returns a 400 error. Moving to another Bedrock endpoint isn't possible, because `bedrock-runtime` is the only one that serves Claude Fable 5.2, and the same is true of Claude Mythos 5.2.

The developer should leave the top-level field out of the request and use explicit cache breakpoints, which mark where caching applies in the prompt. Automatic prompt caching is GA on Bedrock in general, but that status doesn't cover `bedrock-runtime`.